**`ui.render` reads `$.state` and cannot write it**

The `ui.render` hook of a Claude Code mod returns what to draw at a render site, such as a pane. It may read values from `$.state`, the mod's reactive session storage, but it can't write them. Writes belong in a callback such as `onPress` or `onSubmit`, or in a hook for a different event. In this JavaScript, where `count` comes from `atom`, the hook reads and the button's callback writes:

```javascript
on('ui.render', { component: 'Pane' }, async ($, e, next) => {
  if (e.requestId !== 'counter') return next(e)
  const { Box, Text, Button } = $.ui.resolve(e)
  const n = await read($, count)
  return Box({
    children: [
      Button({ key: 'more', label: 'Add one', onPress: () => update($, count, (value) => value + 1) }),
      Text({ children: ['Count: ' + n] }),
    ],
  })
})
```